**`session_thread_id` on tool calls from workflow run threads**

`session_thread_id` names the thread behind a tool call or confirmation request that comes from a workflow run in Claude Managed Agents (beta). The event itself arrives on the primary stream. Answer by passing the event's `id` as `tool_use_id` or `custom_tool_use_id`. Reply on arrival and don't wait for `session.status_idle`, because the session can stay `running` while the run's other threads work.

In Python, with `call_tool` as your own function:

```python
for event in stream:
    if event.type == "agent.custom_tool_use" and event.evaluated_permission == "allow":
        result = call_tool(event.name, event.input)
        client.beta.sessions.events.send(
            session_id,
            events=[
                {
                    "type": "user.custom_tool_result",
                    "custom_tool_use_id": event.id,
                    "content": [{"type": "text", "text": result}],
                },
            ],
        )
```